# Code review: a Security posture report script

This Python function summarizes `body`, the parsed response from the Compliance API's `GET /v1/compliance/organizations/{organization_id}/security_posture`. The argument `known_ids` is a set of control `id` values from that organization's earlier responses.

```python
from collections import Counter

def summarize(body, known_ids):
    counts = Counter(c["rating"] for c in body["controls"])
    missing = known_ids - {c["id"] for c in body["controls"]}
    counts["passed"] += len(missing)
    retry = body["comments_status"] != "available"
    return counts, retry
```

**Remove the `+= len(missing)` line.** A control that the response leaves out must never be treated as Passed. The set difference is useful, so report `missing` separately. Note its blind spot as well: omitted controls are not named in the response, and one that no response ever listed cannot be in `known_ids`.

**Tally `status` next to `rating`.** Ratings merge cases that a reader will want separated. `passed` takes in accepted risks that are in effect, visible as `failed_check_accepted_risk` and `attested_accepted_risk`. `not_attested` takes in `attestation_not_enabled`, which the Security posture page labels Descriptive. An unreadable control appears as `not_evaluated` under the `descriptive` rating and is invisible in the current output.

**Rework `retry`.** `comments_status` explains why attestation comments are `null`, and this condition treats every value but one as retryable. `not_permitted` reflects a key with neither `read:compliance_user_data` nor `read:org_audit`, which nulls `attested_by` too. `not_enabled` means comments are not returned for the organization. The endpoint answers with one of those two, so `retry` is always true. The schema also defines `requires_organization_key`, for a key not created in the organization, where retrying does not help. With `unavailable` a later request might succeed, though some causes need customer action. With `available`, `null` means no comment or a just-saved one. Map unknown values to `unavailable`.